Gabriela is an account director at an agency with fourteen advertising clients. Opening each client's account in turn takes most of a day, and what she needs each time is a quick sense of where trouble is building.

For people in her position, the Supermetrics Ads & Marketing Analytics plugin in the Claude marketplace includes portfolio-analyst. Its listing calls it a read-only health sweep across many ad accounts or agency clients in one pass. It is meant for a user who manages several clients or accounts and asks something like "how are all my accounts doing", or which clients need attention.

Being read-only, the sweep examines accounts without changing them. It differs in scope from the plugin's ad-account-audit skill, which gives a one-off review of a single account with findings ranked by severity.